**Q: Restore finished yesterday on self-hosted Claude Managed Agents. I'd like to tidy up and put workspace retention back to normal today. Any harm?**

There can be. Leave `CMA_SANDBOX_WORKSPACE_KEEP` (Docker Compose) or `dispatcher.retentionDays` (Kubernetes) at the temporary `0` until your usual limit has elapsed since the restore. On some older releases, you must also wait until you upgrade again.

When the value returns, sessions idle for longer than the limit lose `/workspace`, so reset the idle time of those you unpaused beforehand. Then set each value that you noted during the restore in the files of the release running at that time. If you noted none, remove the setting from `.env` so the default applies. Kubernetes already defaults to `0`, so leave it there.